**Conditions for the `requires_action` stop reason**

`requires_action` appears on a thread in a Claude Managed Agents session with async tools (beta) when two things hold together: a call waits on you, meaning that it needs your answer, and nothing else can continue without an answer. A waiting call alone isn't enough. While the agent responds, a script computes, or the server runs a call, the thread stays `running`. Once the thread does go idle this way, `stop_reason.event_ids` names every call that waits on you at that moment.